**`allowMobileSimulatorToolsOutsideSandbox`**

`allowMobileSimulatorToolsOutsideSandbox` is a Claude Code managed setting read by the Claude desktop app. It lets Claude use its tools for the iOS Simulator pane where managed settings require the sandbox, meaning `sandbox.enabled` is `true` and `sandbox.allowUnsandboxedCommands` is `false`. Builds and apps that Claude starts with these tools run outside the sandbox. The key requires Claude Desktop v5.1231.0 or later, and the terminal CLI ignores it.